Before each release, a hotel chain's admin tool runs tests that deliberately call Anthropic's Compliance API with bad credentials. The developer wonders whether these calls eat into production's allowance, the shared limit of 600 requests per minute per parent organization.

That depends on which check the call fails. Authentication comes before the rate limiter, so a test with no key, an unrecognized key, or a Claude API key in place of a Compliance Access Key or Admin API key costs nothing. A test using a valid key without the endpoint's required scope (the permission it needs, such as `read:compliance_user_data`) spends one quota unit and then receives a 403.

The Security posture endpoint is the exception. It checks the scope ahead of the rate limit, so its missing-scope 403 is free. Only the wrong-scope tests against other endpoints need room in the budget.